When a Zoom Virtual Agent integration needs native orchestration, it registers bridge handlers. This guidance comes from the `build-zoom-virtual-agent` skill of the Zoom plugin, a partner-built Claude plugin in Anthropic's anthropics/knowledge-work-plugins repository, which places the registration after waiting for SDK readiness and before handling the conversation lifecycle. Three handlers are named, two written in camelCase and one with an underscore:

```
exitHandler
commonHandler
support_handoff
```